**My script sleeps until 13:30 UTC and then trusts that yesterday's Claude Enterprise Analytics API summaries exist. It usually works. Good enough?**

It will fail on some days. The 13:00–13:30 UTC window is typical for the engagement and adoption endpoints, but data arrives later when an upstream data pipeline runs late, and exact freshness varies by query.

Let the API tell you instead. Requesting a date that is not yet available returns a 400 error that names the most recent available day. Read that day from the error, use it, and retry the newer date later.

If data is still missing well past the typical 1-day lag, the usual cause is a data pipeline failure on Anthropic's side. Contact support if the gap persists.